A moving company's dispatch software runs half on AWS and half on Google Cloud. Its developer plans an agent on Claude Managed Agents that rearranges truck routes, and he needs every message that his code sends to the agent to appear in the company's traces. Five Claude offerings across the two clouds look like candidates.

The feature he needs is OpenTelemetry tracing in the Anthropic SDK, which traces the requests your code sends, such as events sent to a session. For Managed Agents it is listed on two of the five, with all models:

| Platform | Managed Agents tracing |
| --- | --- |
| Claude Platform on AWS | Available |
| Claude Models on Google Cloud (Anthropic managed) | Available |
| Amazon Bedrock | Not listed |
| Amazon Bedrock (bedrock-runtime) | Not listed |
| Claude Models on Google Cloud (Google managed) | Not listed |

All five have SDK tracing for the Messages API.